Suppose you run the Claude Managed Agents service on your own infrastructure and a script of yours uses the SDK to start a session. Your server (`cma-server`) has to authenticate that request. The same is true when someone works through the `ant` CLI, or creates an environment with `cma-server-admin`, the admin CLI. All three callers hold one kind of credential for this purpose, which self-hosted Claude Managed Agents calls the server API key.